# Decision Guide: Will tfcompat See This Change?

`tfcompat OLD NEW`, in `tools/tfcompat` of anthropics/terraform-provider-anthropic, hosts providers built from two checkouts offline and reports each configuration or state that NEW treats worse than OLD when Terraform validates and plans the same generated workspaces. These questions identify changes it cannot detect.

**Does the change involve the API or outside inputs?** `Configure`, read, create, update, delete, and import call the API and are not detected. Neither are the contents of files the provider reads, nor Terraform versions other than the one used for the run.

**Is it a value rule?** It is missed if OLD never states the limit in an error, as with regular expressions, silent custom checks, and semantic equality. A length limit added to an attribute whose description lists its values is missed too, as is a rule between two fields that OLD never allows together.

**Is it a plan-time rule?** It escapes detection if it depends on a value other than the first two tried, on two fields being present together, or on one field changing alone. At create, only the first value is planned.

**Does OLD refuse the case?** The tool cannot see how NEW plans a configuration that OLD validates but will not plan, such as one for an imported resource, or a destroy that OLD refuses.

**Is it a type change?** Those go undetected on computed data source attributes and on resource attributes that OLD holds only as null.

**Could the report be imprecise?** An attribute that became sensitive appears as a planned update, and a failure tied to no file or resource is one finding for the whole workspace.